On Tunde's customer operations team, every person chats with AI alone, in a separate window, with separate habits. As department head, he suspects the group would gain more if people and AI worked together as a team, but he does not know how to get his staff ready.

The matching resource on Claude Academy is "Building effective human-agent teams", which is in beta. It explores the benefits of moving from single-player to multiplayer AI and teaches how to prepare a team for that shift. Tunde can find it under "Start here" in the AI Fluency collection. The other two starting points there, "AI Fluency: Framework and foundations" and "AI capabilities and limitations", cover the 4D framework for collaborating with AI and what large language models can and cannot do.